**Q: My plan on Windows: install and sign in to `ant` in WSL, then run my Claude Managed Agents script outside WSL like I always do. Any problem?**

The first half is fine and the second half needs to change. Windows users can install Anthropic's `ant` CLI inside Windows Subsystem for Linux (WSL) with the curl command and sign in there:

```bash
curl -fsSL https://platform.claude.com/install/ant.sh | sh
ant auth login
```

Once you sign in with the CLI inside WSL, your code has to run inside WSL too so that it finds that sign-in. Launch the script for the Claude Managed Agents beta from your WSL shell, the same place where you ran `ant auth login`.